If your requests go through Claude Platform on AWS, expect to adjust the introductory examples for autonomous agents instead of copying them unchanged. The same is true on Claude Models on Google Cloud (Anthropic managed). Each of these platforms has its own setup steps, which you follow instead. The reason is that the Claude Managed Agents (beta) quickstart examples were written for the Claude API.